`earnings-preview-single` is a skill included in the S&P Global plugin for Claude. It generates a concise equity research earnings preview, 4-5 pages long, for a single company. To produce it, the skill analyzes the most recent earnings transcript, the competitor landscape, valuation and recent news.